A division president preparing a board presentation wants concrete pictures of what daily work might look like half a year into adopting AI. Anthropic's Enterprise AI Transformation Guide offers such a vision, saying that six months from now an enterprise "could look radically different." It gives three examples. Engineers ship features 5x faster with AI pair programmers that understand the entire codebase. Customer service teams resolve complex issues in minutes instead of days, using AI agents. Financial analysts run sophisticated models that once required teams of quantitative experts. He can use these to illustrate engineering, support and finance for the board. Because the guide frames them as what could happen, he should present them as Anthropic's vision of a possible outcome and avoid calling them measured results.